Moving a computer use integration from Claude Sonnet 5 to Claude Sonnet 5.5 calls for a check of the tool version in the request. On the Claude API, and likewise on Claude Models on Google Cloud (Google managed), the newer model turns away an earlier version of the tool. The version that it won't accept there is `computer_20251124`.